**Q: Size limits for Artifact version ZIPs from the Compliance API?**

Three limits apply to an archive from `GET /v1/compliance/apps/code/artifacts/{artifact_id}/versions/{version_id}` with `multi_file_format=zip`. They are expressed in terms of the archive's index, `files.json`, where `files` lists the files included and `omitted_files` lists the version's files left out:

- `files` and `omitted_files` together list at most 21,000 files.
- None of those files is over 32 MiB.
- The `size_bytes` values of the files in `files` add up to at most 1 GiB.

The count and the per-file limit cover both lists, while the 1 GiB total counts only included files. `size_bytes` is measured before compression, so that total refers to uncompressed sizes.